**Two workspaces, two different failures when I attach a bucket through the Admin API: `human_review_on_with_external_storage` on one, `approval_required` on the other. Can I fix both in my request body?**

Only the first. Enterprise Frontier Safeguards (EFS, in beta) needs Anthropic Human Review off, and `human_review_on_with_external_storage` in `error.details.error_code` says it is still on. Set `inference_data_privacy.human_review` to type `disabled` in the same request as the attach, as in this Python call:

```python
client = anthropic.Anthropic()

workspace = client.beta.organization.workspaces.update(
    "wrkspc_01JwQvzr7rXLA5AGx3HKfFUJ",
    inference_data_privacy={
        "safeguards_storage": {
            "type": "external",
            "external_storage_id": "estrg_01SDCCSbTxrXDpWc1phhtcfK",
        },
        "human_review": {"type": "disabled"},
    },
    betas=["efs-2026-10-01"],
)
```

`approval_required` concerns your organization rather than your payload: it doesn't have Anthropic's approval to turn off Anthropic Human Review. Unless the error's `message` lists changes that were saved, a request that fails with either code changes nothing.